Chronograph's sales teams built custom workflows in Claude that monitor media sources and industry announcements for leads. Anthropic's case study on the private equity analytics company says that these workflows save dozens of hours weekly and replace expensive vendor tools. Michael Santos, Global Head of Sales at Chronograph, said that integrating Claude, and especially its Model Context Protocol (MCP) integrations, helps reps "save significant time on administrative tasks before and after meetings."